**Where the full plugin MCP tool name is required**

The full name `mcp__plugin_<plugin-name>_<server-name>__<tool-name>` is how Claude Code configuration refers to a tool from a plugin-bundled Model Context Protocol (MCP) server. It is the form to use in permission rules, a skill's `allowed-tools` list, a subagent's `tools` field and hook matchers. For the `query` tool of `database-tools` in `my-plugin`, that is:

```
mcp__plugin_my-plugin_database-tools__query
```

A hook matcher built on the bare server key, such as `mcp__database-tools__.*`, never fires for a plugin-bundled server.